**We blocked a connector in our Claude Enterprise org and now want people to be able to request it again. Is there an API call for that?**

Yes, the Connectors API (in beta, Claude Enterprise organizations only) has a Delete Connector Request Block endpoint: `DELETE /v1/organizations/connector_request_blocks/{directory_connector_id}`. A Connector Request Block is what keeps members from asking for a connector, and this call removes your organization's block for one directory connector, so members can ask for it again. Put the connector's directory ID, which starts with `mcpd_`, in the path. Authenticate with an Admin API key that has the `write:connector_requests` scope, and send the header `anthropic-beta: ce-connectors-2026-09-16`. Each call handles a single connector.